`tunnel.connectTokenSecret` is the Helm value that names the Secret holding the connect token for a Claude Enterprise MCP tunnel. To move to a new Secret that you created, record the current name, set the new name, and apply the change. Then wait until no old pod remains and each new pod is Ready, which means connected to Anthropic. If the new pods never reach Ready, keep the old token, restore the old name, and apply again.